A head of corporate development is preparing a calendar for the six months after an acquisition and asks the legal team when its checkpoints fall. She assumes the first one lands on the day right after closing.

In the tracker kept by the integration-management skill, it lands a week out. The skill, a post-closing M&A tracker in the corporate-legal plugin of Anthropic's anthropics/claude-for-legal repository, divides the workplan into four phases, each with a target date counted from the close date:

```yaml
workplan:
  day_1:
    target_date: "[close_date + 7 days]"
    items: []
  day_30:
    target_date: "[close_date + 30 days]"
    items: []
  day_90:
    target_date: "[close_date + 90 days]"
    items: []
  day_180:
    target_date: "[close_date + 180 days]"
    items: []
```

Despite its name, `day_1` targets seven days after close. The remaining three phases match their labels at 30, 90 and 180 days, so her calendar needs four entries.